**The `incomplete_` prefix**

`incomplete_` is the prefix that Resumable Messages (Claude API, beta) puts before a block's type to form the type of an `incomplete_content` item, which shows a paused response's unfinished block. A `text` block gives `incomplete_text`. The other current types are `incomplete_thinking`, `incomplete_connector_text`, `incomplete_tool_use`, `incomplete_server_tool_use` and `incomplete_mcp_tool_use`. The set is open, as new types can be added. `redacted_thinking` is the exception: no prefixed type exists for it, and a stop inside such a block leaves `incomplete_content` empty.